The `package.json` of the Zoom plugin's Hello World Zoom App example declares four dependencies and two npm scripts. The `start` script runs `node server.js`, while `dev` runs `nodemon server.js`. Once started, the server listens on `process.env.PORT` when that variable is set and on port 3000 otherwise.

```json
"scripts": {
  "start": "node server.js",
  "dev": "nodemon server.js"
},
"dependencies": {
  "express": "^4.18.0",
  "cookie-session": "^2.0.0",
  "axios": "^1.6.0",
  "dotenv": "^16.0.0"
}
```